Eight data sources are reachable from Claude through a single server at mcp.windsor.ai: Google Merchant Center, Google Ads, Google Search Console, Google Analytics 4, Microsoft Ads (also called Bing Ads), Meta Ads, Shopify and WooCommerce. The connection to that address is made by Windsor Shopping, a connector included in the Claude marketplace plugin Windsor.ai for Shopping Feeds.